**After step one of my automation succeeds, what do I hand to step two?**

*Step one registers our S3 bucket for customer-owned storage.*

Pass along the `id`. Registering a bucket for Enterprise Frontier Safeguards (EFS, in beta) customer-owned storage through the Claude Admin API returns Anthropic's record of the bucket, an object whose `type` is `external_storage`. These are four of its fields:

```json
{
  "type": "external_storage",
  "id": "estrg_01SDCCSbTxrXDpWc1phhtcfK",
  "status": {
    "type": "pending_configuration"
  },
  "setup_template_version": null
}
```

The identifier begins with `estrg_`, and later setup steps need it, so store it where they can read it. If step one checks the result, expect `pending_configuration` in `status.type` and `null` in `setup_template_version`. The full response also has `display_name`, `provider_config`, `created_at` and `updated_at`.